**Worked Example: Giving Claude Two Go Functions to Call**

A bookshop assistant written with the Anthropic Go SDK needs to check stock and look up store hours. Both abilities become tools for the beta tool runner, the SDK component that executes Claude's tool calls. The stock tool starts as a struct describing its input:

```go
type StockInput struct {
    Title string `json:"title" jsonschema:"required,description=The book title"`
}
```

Two tags sit on the field. The `json` tag gives its name, and the `jsonschema` tag next to it marks the field as required and supplies a description.

The tool itself comes next:

```go
stockTool, err := toolrunner.NewBetaToolFromJSONSchema(
    "check_stock",
    "Check how many copies of a book are in stock",
    func(ctx context.Context, input StockInput) (anthropic.BetaToolResultBlockParamContentUnion, error) {
        return anthropic.BetaToolResultBlockParamContentUnion{
            OfText: &anthropic.BetaTextBlockParam{
                Text: fmt.Sprintf("3 copies of %s are in stock", input.Title),
            },
        }, nil
    },
)
if err != nil {
    log.Fatal(err)
}
```

Count the arguments: a name, a description and a handler. A schema is not among them, because the SDK derives it from the tags on `StockInput`, the type of the handler's second parameter. Inside the handler, `input.Title` is an ordinary string field of a typed struct. The answer goes back as text through `OfText`, one field of the `BetaToolResultBlockParamContentUnion` return type.

Build `hoursTool` the same way with its own input struct, then hand both tools over together:

```go
runner := client.Beta.Messages.NewToolRunner(
    []anthropic.BetaTool{stockTool, hoursTool},
    params, // an anthropic.BetaToolRunnerParams
)
```

The `[]anthropic.BetaTool` slice is the first argument and the `anthropic.BetaToolRunnerParams` value is the second. Since the tools travel apart from the message parameters, adding a third tool later means extending the slice and leaving `params` as it is.